# One Endpoint, Three Addresses: List Sessions Across Platforms

List Sessions is a beta endpoint of the Claude API that returns Managed Agents sessions. On Anthropic's own host it is `GET /v1/sessions` at `https://api.anthropic.com`, authenticated with the header `Authorization: Bearer $ANTHROPIC_API_KEY`. The same operation can be called on two cloud platforms, Claude Platform on AWS and Google Cloud (Anthropic managed). Each has its own URL and its own way of authenticating the caller.

**Claude Platform on AWS.** The AWS region is built into the hostname:

```
https://aws-external-anthropic.$AWS_REGION.api.aws/v1/sessions
```

The request carries no Anthropic API key as a bearer token. It is signed with AWS SigV4, a signing method based on AWS credentials, which curl applies through two options:

```bash
--aws-sigv4 "aws:amz:$AWS_REGION:aws-external-anthropic" \
--user "$AWS_ACCESS_KEY_ID:$AWS_SECRET_ACCESS_KEY"
```

The final segment of the signing string is the service name, `aws-external-anthropic`, and that same name opens the hostname.

**Google Cloud (Anthropic managed).** The host is `claude.googleapis.com`, and the path names a project, the location `global` and a workspace before it reaches the endpoint:

```
https://claude.googleapis.com/v1/projects/$ANTHROPIC_GOOGLE_CLOUD_PROJECT/locations/global/workspaces/$ANTHROPIC_GOOGLE_CLOUD_WORKSPACE_ID/invoke/v1/sessions
```

Here the credential travels as a bearer token again, but it is a Google Cloud access token that `gcloud` prints:

```bash
-H "Authorization: Bearer $(gcloud auth application-default print-access-token)"
```

All three URLs end in `/v1/sessions`. They differ in what comes before that suffix and in the credential: an Anthropic API key for `api.anthropic.com`, a SigV4 signature for AWS, and a Google Cloud access token for `claude.googleapis.com`.